**What's `tool_changes` on a Claude compaction block? Is it just informational, and is it applied once?**

It's functional, and it applies repeatedly. The field records tool changes made by mid-conversation `role: "system"` messages that were summarized, and it's written when the compaction request carries the `inline-tools-2026-09-15` beta header. The Claude API then applies those recorded changes on each request that includes the block, so send the block back unmodified with that header every time. A missing field produces no rejection: the API accepts the block but applies nothing. In that case, state the tool changes again in a `role: "system"` message directly after your next `user` message. This is part of the compaction beta (`compact-2026-09-04`), whose preserved-thinking support includes models such as `claude-mythos-5-2`.